**Positional prompting and smaller steps**

Positional prompting means describing a control by where it sits and how it looks, as in "the blue Submit button in the bottom-right". It is the recommended response when Claude's computer use tool on the Claude API clicks a completely wrong element. That symptom usually comes from an ambiguous instruction or from nearby elements that look alike. A second measure works together with it: split the interaction into smaller steps instead of requesting everything in one instruction.